# Decision guide: an MCP-app widget is misbehaving

MCP-app widgets live in a sandboxed `<iframe>` inside a host such as Claude Desktop or claude.ai, restricted by sandbox and Content Security Policy (CSP) attributes. The iframe-sandbox reference in Anthropic's `build-mcp-app` skill reports that each failure it documents was observed as a silent blank iframe until fixed, with the error visible only in the iframe's devtools console. The questions below follow from that.

**Is the host console empty?** That is expected, because the iframe has a console of its own. In Claude Desktop, choose View → Toggle Developer Tools, then use the context dropdown at the top-left of the Console tab to switch from "top" to the widget's iframe. CSP violations, uncaught exceptions and import errors all appear there, and the host's main console stays silent.

**Does a top-level `await` throw?** Older iframe contexts are the cause. Move the module body into an async IIFE, an immediately invoked function expression:

```js
(async () => {
  const app = new App({ name: "…", version: "…" }, {});
  // …
})();
```

**Did an edit fail to appear after restarting the server?** The host caches UI resources, so a server restart may leave the old widget on screen. Quit the host application completely with ⌘Q or Alt+F4, then launch it again.